High technical depth is called for in both demos and enterprise proposals under the Brand Voice plugin, which Tribe AI built for Claude Cowork. A proposal is the more formal of the two, high against medium-high, and the less energetic, medium against high. Presenters follow "Show, don't just describe", while proposal writing follows "ROI and precision". Both rows belong to the Tone-by-Context Matrix in the plugin's guideline template.